A systems administrator at a manufacturing company has already set who can open which folders and records across the company's tools. When colleagues propose an AI assistant that draws on all those tools, she asks whether it would show people material they cannot open today.

Glean's listing in the Claude Marketplace says Glean respects and enforces existing source permissions, meaning the access rules already set in each connected system. The stated result is that information stays within the access boundaries the organization has set. By Glean's account, the rules she configured continue to apply. The listing also names a further component, Glean Protect, which adds sensitive-content detection and AI security controls on top of permission enforcement. Glean groups both under "Keep AI within guardrails."